**Q: Halfway through the memo I realized I want a year-over-year comparison, and I'm second-guessing my growth number. What do I ask Claude?**

For the comparison, go back to your first conversation with Claude, the Claude Cowork one where the ratio analysis happened, and ask what has moved since the last credit cycle:

```
what changed vs. the FY24 review — leverage, coverage, working capital
```

For the growth rate, ask Claude to pressure-test the assumption against the borrower's own commentary and see whether it should move a cell:

```
is my 8% FY26 growth too rich? what did the borrower actually say about the pipeline in their Q4 narrative
```

In the sample renewal behind these prompts, the borrower's Q4 guidance was "mid-single digits, 4-6%", below the modeled 8%.